**Message order when a background task finishes**

As a background task comes to an end in the TypeScript Claude Agent SDK, the host sees that task's `task_updated` and its `task_notification` first. This sequence dates from release 0.3.292, and code that handles task completion can expect both of those messages to be in hand already when the later one shows up. The message that was moved behind them is `background_tasks_changed`.